The enrollment date for Access Transparency sets the boundary of what the feature covers: human access by Anthropic personnel to content written to the Claude API on or after that date. Older content sits outside the guarantee. An `anthropic_access` event may still appear in the Compliance API Activity Feed when someone views pre-enrollment content, but retroactive coverage is not promised, so a missing event for such content proves nothing about whether it was viewed.